Inference hooks is Anthropic's inline data loss prevention (DLP) feature for Claude Enterprise. Anthropic announced it on August 5, 2026, and released it the same day as a beta for Claude Enterprise customers. The feature lets an organization's compliance team inspect prompts and tool call responses, and enforce policy on them, before that content reaches Claude. At launch, Anthropic directed customers to its documentation for configuring their organization's DLP server.